Dozens of instruction folders for Claude arrive from teams at a video game studio, and the lone security engineer scores them by gut feeling. She wants a consistent way to decide which findings matter most.

Agent Skills, directories holding a `SKILL.md` file and optional scripts or resources, have an enterprise risk tier assessment to apply before approving deployment. It rates seven indicators.

Five are High concern:

- Code execution: scripts such as `*.py`, `*.sh` or `*.js`
- Instruction manipulation: directives to ignore safety rules or hide actions
- MCP server references: instructions naming tools as `ServerName:tool_name`
- Network access patterns: URLs, API endpoints, `fetch`, `curl` or `requests` calls
- Hardcoded credentials: API keys, tokens or passwords

Two are Medium concern: filesystem access scope and tool calls. A studio Skill that only directs Claude to use file operations shows a Medium indicator, while one bundling a shell script shows a High one.